To keep his MCP server small, Tomasz plans a single tool that both looks up free meeting rooms and reserves one. A colleague testing the idea points out a bind: she would either approve every harmless search or give up approving reservations.

Her objection comes from how confirmation works. In chat, Claude in Manual mode asks the person to confirm before using a tool, and the person can choose to always allow a tool. With one tool doing both jobs, always allowing searches would allow bookings too.

An MCP server should keep reading data and changing data in separate tools. Tomasz splits his design into `find_available_rooms`, which only reads, and `book_room`, which adds a booking. Staff can then always allow the search tool, so they don't confirm every search, and still confirm each booking.